A university research computing lead worries about a shortcut in Claude Code. A student's plugin could watch the model request a command, then run that same command itself before anyone approved it.

The concern is real, because a mod, meaning a plugin whose behaviour lives in a hooks module, has effects of its own that open no dialog and ask no classifier. For that reason the built-in `sec-default` mod keeps a person's mod from using such an effect to carry out a call the model sent until that call is allowed. It remembers inputs the model sends and matches them against effects such as a `$.tool.call` or `$.mcp.call` of the same tool on the same arguments.

This protection is best effort. Against a mod that means harm, the control she should use is `allowManagedModsOnly`.